When your own server runs agents and sends its model calls to Claude through a Microsoft Foundry resource, the thing to check for zero data retention is the Azure subscription holding that resource. If Anthropic has enabled legacy zero data retention (Legacy ZDR) there, the server's model calls receive the same coverage as any other Foundry call. This is how Legacy ZDR applies to self-hosted Claude Managed Agents on Foundry.